Claude Science supports target and indication assessment as part of early-stage research planning. Anthropic's product guide lists five inputs for this work: PubMed, ChEMBL, ClinicalTrials.gov, Open Targets and internal program files. The assessment therefore combines four named outside resources with an organization's own program material. The guide places this use case in the stage of the research lifecycle that it calls "Discover and plan."